Before reusing a Messages API request for asynchronous batch processing on the Claude API, check it for settings that batches don't allow. Remove `stream`, `speed` and `fallbacks`, and change any `max_tokens: 0`. Also take out the wait tool and any `status` placed on a `tool_result`, as these are async tool features. The Message Batches API supports most other Messages API features.